**"Building with the Claude API" on Claude Academy**

"Building with the Claude API" is a course on Claude Academy. Its modules, in order, are Accessing Claude with the API, Prompt evaluation, Prompt engineering techniques, Tool use with Claude, RAG and Agentic Search, Features of Claude, Model Context Protocol, Anthropic apps - Claude Code and computer use, and Agents and workflows. RAG stands for Retrieval Augmented Generation. The course starts with getting an API key and making a request, and its last teaching module covers agents and workflows.